Rosa manages laptops for a hardware company and doesn't want staff filling their project folders with copies of repository files. She is looking for the switch that stops it.

In Claude Desktop 20.12914.0 or later on third-party inference, users can add files from a GitHub repository to a project through the local GitHub connector, the server built into the app. To turn that off, Rosa sets `get_file_contents` to `"blocked"` in the `toolPolicy` field, the per-tool approval locks, of the connector's `managedMcpServers` entry. The block has a side effect: Claude can no longer read files in repositories through the connector either. Existing copies are removed the next time a user opens the project's page or Claude works in it, except edited copies, and except while the sign-in is expired or revoked, GitHub is unreachable, or the IP allow list refuses the device.